**Promptable is the interim label**

Promptable is how to treat an offering built on Claude while its classification is unclear and your Anthropic account team hasn't yet answered. The label means end customers (your own customers) give open-ended instructions and get open-ended output, whereas non-promptable means one or both are reliably limited. Contact the account team before you go live. Describe what end customers can enter, what they see, and how you enforce the limit.